Changing which tools a conversation has from one turn to the next, without giving up the prompt cache, became possible in beta for developers using the Claude API. Anthropic published the news on July 24, 2026, in the Claude changelog, where it is marked as a beta for API accounts. The capability covers both adding and removing tools and is known as mid-conversation tool changes.